**`wait` as a custom tool name in `tools`**

`wait` can appear in `tools` as the name of a custom tool, but the Claude Messages API doesn't count that tool as the async wait tool. If `messages` contain a running result or a late result and the custom tool is the only `wait` present, the response is a 400 error containing `a request with a running or late result needs an entry for the wait tool`. The fix has an order: rename the custom tool along with its earlier calls in `messages`, and then declare the wait tool.